**House style for tool definitions: section 4 of a team handbook for Claude Messages API projects**

A user-defined tool goes in the request's `tools` parameter with a `name`, a `description` and an `input_schema` (a JSON Schema object). These rules govern what we write in each definition.

**4.1 A description answers four questions.** It says what the tool does, when to use it, what data comes back, and what each parameter means. Reviewers reject definitions like this one:

```json
{
  "name": "get_stock_price",
  "description": "Gets the stock price for a ticker.",
  "input_schema": {
    "type": "object",
    "properties": {
      "ticker": {
        "type": "string"
      }
    },
    "required": ["ticker"]
  }
}
```

The description is a single short sentence and `ticker` carries nothing but a type, so Claude is left with many open questions about how the tool behaves and how to use it.

**4.2 Examples are a choice, not a default.** The `input_examples` field is optional. It takes an array of example input objects, and every object has to be valid under the same tool's `input_schema`.

**4.3 Spend examples on hard inputs.** Concrete valid inputs show Claude how to use a tool more effectively, and they help most when the tool has nested objects, optional parameters or format-sensitive inputs.

**4.4 Record the cost in the pull request.** Every example adds input tokens. Estimate about 100 for an example made of a few flat values and about 200 for one containing nested objects.

**4.5 Check the kind of tool first.** User-defined tools accept `input_examples`. Among Anthropic-schema client tools, which are declared by a date-versioned `type`, only some accept the field. Confirm support in the tool reference's table of tool definition properties before adding it to one of them.